**Is there any built-in way to trace a Managed Agents session?**

*We've started running Managed Agents alongside plain Messages API calls, and I have very little insight into what happens after a request leaves my server.*

Claude Platform supports this through OpenTelemetry (OTel), the vendor-neutral tracing standard. The Claude API and the Anthropic SDK can both produce OTel traces, and they trace three kinds of activity: Messages API requests, tool uses, and Managed Agents sessions. You view those traces in the observability platform you already have. For Managed Agents in particular, note which side records what: SDK tracing and API tracing each capture Sessions API requests, but only API tracing captures the individual Managed Agents turns.